**Porting Claude Managed Agents code to Ruby. `system:` or `system_:`? `send` or `send_`?**

Use the underscore in both cases: `system_:` and `send_(`. Ruby already has `Kernel#system` and `Kernel#send`, and Anthropic's Ruby SDK appends a trailing underscore so that its own names don't shadow those built-in methods. Apply these spellings everywhere in your Managed Agents code, in updates as well as in creation calls. Changing an existing agent's system prompt, for instance, looks like this:

```ruby
updated_agent = client.beta.agents.update(
  agent.id,
  version: agent.version,
  system_: "You are a helpful coding agent. Always write tests."
)
```

Since you're porting, don't extrapolate Ruby names from cURL request shapes or from another language's SDK.